**Marketplace ownership and `owner.type`**

`owner.type` tells a Claude Enterprise Plugins API client whose marketplace a plugin lives in. A marketplace is a container of plugins, owned either by the organization or, as a personal marketplace, by one member. The value `organization` marks the first kind and `user` the second. A plugin's name is unique within its marketplace. An organization-owned plugin includes these fields:

```json
{
  "name": "sales-toolkit",
  "owner": { "type": "organization" },
  "marketplace_id": "marketplace_01Lp8uM5qS1yG6tV3aW4kQ7r"
}
```